The token endpoint of an authorization server connected through Claude Tag's **Federated agent access** may include a path, as in `https://auth.example.com/oauth2/token`. It can't include a port, a query, a fragment or sign-in details. This differs from a gateway address, which is limited to an HTTPS host with no path. Enter the public address that the authorization server answers on.